**A 404 for an organization that exists**

Dev, an IT contractor, wrote a script that lists what each employee has saved as personal instructions for Claude. It ran without trouble for his first client. For the second client, a small design studio, the same request comes back with a 404, although he has checked the organization's UUID three times.

The cause is the studio's plan. The Claude Compliance API endpoint `GET /v1/compliance/organizations/{org_uuid}/user_preferences`, which is in beta, works only for Enterprise organizations. Any other organization returns a 404, and that includes a Console organization or one on the Team plan. Dev's first client is on Enterprise, while the studio is on the Team plan.

Retyping the UUID won't change the answer. When this endpoint returns a 404, Dev should check whether the organization is an Enterprise one.